# Comparing the four products that Zoom RTMS supports

Zoom Realtime Media Streams (RTMS) delivers live media from four Zoom products to a developer's backend. According to the Zoom plugin's `zoom-rtms` skill, they differ in three respects: the webhook events that announce a stream, the payload field that identifies it, and the type of app required.

| Product | Webhook events | Payload ID | App type |
|---|---|---|---|
| Meetings | `meeting.rtms_started` / `meeting.rtms_stopped` | `meeting_uuid` | General App |
| Webinars | `webinar.rtms_started` / `webinar.rtms_stopped` | `meeting_uuid` | General App |
| Video SDK | `session.rtms_started` / `session.rtms_stopped` | `session_id` | Video SDK App |
| Zoom Contact Center Voice | Product-specific RTMS/ZCC Voice events | Product-specific stream/session identifiers | Contact Center / approved RTMS integration |

Meetings and webinars are the closest pair. Both run on a General App, and both identify themselves with `meeting_uuid`. The webinar events have their own `webinar.` prefix, yet the identifier field keeps the meeting name, a point the skill flags with the note "same!".

Video SDK sessions keep the started and stopped pattern but change everything around it. The prefix is `session.`, the identifier is `session_id`, and the app is a Video SDK App.

Zoom Contact Center Voice (ZCC Voice) differs most at the event level, since it adds an event family of its own with product-specific payloads. The difference does not extend to transport. Once a connection is made, the core signaling and media socket model is shared across products, and the skill says to treat Contact Center Voice as the same transport model with its own event payloads.